Developer API keys, the secrets sent with requests that call Claude, are obtained in the Claude Console. You create one on the API keys page at `platform.claude.com/keys/api-keys`. The Admin API on Claude Platform has endpoints for key management, including List API Keys and Retrieve API Key, but they cannot supply a usable key. They give back a partly hidden hint of the secret and never the secret, so key creation in the Console is the route to take.